**Are prompt cache reads always 10% of the input price on Claude?**

*My cost spreadsheet multiplies base input price by 0.1 for cache reads on every Claude model. A colleague says that's wrong.*

Your colleague is right, because the price of a prompt cache read depends on the model. There are three rates, each a share of the model's base input price:

- **2.5%:** Claude Fable 5.2, Claude Mythos 5.2, Claude Fable 5.1, and Claude Mythos 5.1.
- **5%:** Claude Opus 5.6, Claude Opus 5.5, Claude Sonnet 5.6, and Claude Sonnet 5.5.
- **10%:** other models.

Claude Sonnet 5.6 shows the error. Its base input price is $2 per million tokens, so your formula gives $0.20, while a cache read really costs $0.10 per million tokens. Store the rate per model in the spreadsheet.